**A missing test suite is no reason to stop fixing history edits**

Removing code that rewrites earlier turns is safe to propose even when nothing scores the application's Claude outputs. Only three changes call for building a minimal eval as the next step, because they alter behavior: replacing the compaction scheme, dropping thinking at a boundary, or changing what Claude is told or trusts. Meanwhile a preserved-thinking migration, which keeps replayed `thinking` blocks valid, still has a number to track, namely the count of dropped thinking blocks.